**Using existing tlog-tiles tooling with Access Transparency log keys**

A Go developer with the `github.com/transparency-dev/formats` module, or anyone with tlog-tiles tooling that handles ECDSA note keys, can pass in the ECDSA key string from the beta Access Transparency transparency log of Anthropic's Compliance API. After base64 decoding of the string's last part, a leading `0x02` byte marks an `ecdsa_p256_sha256` key. A leading `0xff` byte with the text `axt.anthropic.com/ml-dsa-65` behind it marks an `ml_dsa_65` key. In both cases the DER-encoded public key comes after that type identifier. The string is the `verifier_key` field returned by `GET /v1/compliance/transparency_log/keys`.